Someone who joined the waitlist and still has no invitation may simply not have been reached yet. Anthropic adds people in waves, and signing up carries no promise of a particular date; an email arrives when it is your turn. People who do get in should expect that features can change over time. Both points follow from the status of Claude Duet, which is a research preview of Claude for Pro, Max, and Ultra users in Brazil, India, Indonesia, Japan, and the US.